A support engineer at a property management company gets a complaint that a tenant-summary job produced odd output. Before anything else, he wants to learn which revision of the agent the job points to and what it is wired to, something his team tracks in a spreadsheet that has gone stale.

In Claude Managed Agents (beta), the deployment object carries those references itself. A deployment is a configured instance of an agent, and the Pause Deployment endpoint of the Claude API returns it with fields like these:

```json
{
  "agent": {
    "id": "agent_011CZkYpogX7uDKUyvBTophP",
    "type": "agent",
    "version": 1
  },
  "environment_id": "env_011CZkZ9X2dpNyB7HsEFoRfW",
  "vault_ids": ["vlt_011CZkZDLs7fYzm1hXNPeRjv"]
}
```

The `agent` object holds an `agent_` ID, `type: "agent"` and a numeric `version`. The environment is a single `env_` ID, and vaults are an array of `vlt_` IDs.